A customer-support bot on Claude Fable 5.1 prints the current time into its system prompt on every turn. No request fails, and the owners want to learn whether this habit is a hidden problem without changing live behavior.

They can send the Claude API beta header `thinking-binding-controls-2026-08-01` while leaving `prefix_mismatch_behavior` unset. Preserved thinking binds each `thinking` block to the conversation prefix before it, and a changing timestamp alters that prefix. On a request that gets no error, which is possible on Claude Fable 5.1 with the field unset, the response's `input_transformations` array lists each failing block as a `thinking_mismatch_allowed` entry.

Such an entry has a `path`, and its `reason` is always `prefix_binding_mismatch`. It means that the block failed the prefix check but reached the model unchanged and was billed. Expect several entries, because every thinking block after the edit gets one.